**The Sentry CLI plugin shows "Verified" on its Claude marketplace page. I take that to be about who the developer is. Have I got that right?**

You have. On the Claude marketplace listing for the Sentry CLI plugin, "Verified" is the value given for the developer tier, and the listing explains the label this way: "Verified plugins come from developers whose identity Anthropic has verified." By that wording, the thing Anthropic has checked is the identity of the developer behind the plugin, and the tier describes where the plugin comes from. The plugin that holds this tier provides skills for using the Sentry CLI to interact with Sentry from the command line.